The visibility dropdown in Claude's share dialog controls whether a chat's direct link works. To unshare, click "Share" in the chat's upper right corner, or, if it isn't shown, open the three-dot menu "···" by the chat's title and select "Share session" or "Share chat." Then click the visibility dropdown and change it from "Public" to "Private," which disables the direct link.